**Hi all! I'm a product designer sketching the customer journey for our app, which uses Linked billing through Claude Platform OAuth. I've already got the approval page on my map. Is that the whole customer-facing side, or am I missing touchpoints?**

Two more go on the map: spend caps and emails. Both are part of what your customers see when your app uses Linked billing, alongside the approval page that you have already drawn.

Expect to revisit the sketch. Claude Platform OAuth is a Beta Service, and its endpoints, parameters, and behavior can change during the beta. As prerelease software, it also might not be suitable for production use.